**How to set up Claude's voice mode on the web or Claude Desktop**

Voice mode lets you speak to Claude and hear its answers. These steps apply to the web and to Claude Desktop.

**Start and stop a conversation**

1. Log in to your Claude account and start a new chat.
2. Select the sound wave symbol in the lower right corner of the chat window.
3. Talk. Your words appear in the chat input automatically, and Claude responds when you finish the prompt.
4. Click "Stop" in the lower right corner when you are done. Claude stays in voice mode until you do.

**Change the voice**

You pick a voice the first time you start voice mode, and each language has its own set. To pick another one later, open Settings > Capabilities and scroll down to Voice settings. If Voice isn't listed there, look in Settings > General. Clicking an option plays a preview, and a second click stops it.

**Set the spoken language**

Go to Settings > Capabilities and find Voice > Spoken language. When Voice doesn't appear under Capabilities, the path is Settings > General, then Voice > Language. Languages other than English are in beta.

**Switch the model or the effort level**

Click the model selector while voice mode is on to change models in the middle of a conversation. You choose a model, such as Sonnet, Opus or Haiku, without choosing a specific generation, and the models on offer follow your plan. The effort level in voice mode can differ from the one you picked in text chat. If effort shows up in the model selector during voice mode, you can change it there.